Having "AWS" in a platform's name does not settle which model ID it expects for Claude Sonnet 5.6. Claude Platform on AWS uses the short ID `claude-sonnet-5-6`, just as the Claude API, Microsoft Foundry, and both the Google managed and Anthropic managed variants of Claude Models on Google Cloud do. The exception is Amazon Bedrock (bedrock-runtime), where a request for this model must name `global.anthropic.claude-sonnet-5-6`.